**`SessionStore` retention**

A `SessionStore` is the Claude Agent SDK adapter that mirrors session transcripts to an object store, key-value store, or database that you run. The SDK never deletes from that store on its own. Retention is the adapter's responsibility, and there are two ways to meet it: rely on the backend's expiry or lifecycle mechanism, or run scheduled cleanup. Choose the policy according to your compliance requirements.